`claude-agent-sdk` is the PyPI package for the Python Claude Agent SDK. The `/new-sdk-app` command in Anthropic's agent-sdk-dev plugin installs it without naming a version, since pip installs the latest by default:

```bash
pip install claude-agent-sdk
```

After installation, the command has Claude check which version is present by running:

```bash
pip show claude-agent-sdk
```